**Holding the authorization code until the issuer is checked**

When the browser returns to an MCP client's callback with an authorization code, the client may not forward that code right away. No token endpoint receives it until the response has passed a validation step. In the 2026-07-28 version of the Model Context Protocol authorization specification, this ordering is a MUST. The step in question examines `iss`, the parameter identifying the issuer of the response, and is the validation set out in RFC 9207 Section 2.4.